**`include_archived`**

`include_archived` is an optional boolean query parameter on List Agents, the `GET /v1/agents` endpoint of the Claude API's Managed Agents beta. It decides whether archived agents appear in the results. Its default is false, which means a request that omits it returns no archived agents. Setting it to true adds them to the list.

```bash
curl "https://api.anthropic.com/v1/agents?include_archived=true" \
    -H 'anthropic-version: 2026-10-21' \
    -H 'anthropic-beta: managed-agents-2026-04-01' \
    -H "Authorization: Bearer $ANTHROPIC_API_KEY"
```